**Timeline: How an Agent Architecture Grows**

Anthropic's guide "Building Effective AI Agents" holds that an architecture should evolve with a team's needs, and it gives two progressions that begin with one agent.

**An e-commerce platform (not named in the guide)**

- **Phase 1.** A single agent handles customer inquiries, with the aim of proving value.
- **Phase 2.** A routing pattern separates order status, product questions and complaints.
- **Phase 3.** Each category gets a specialized agent, and the agents share context.
- **Phase 4.** A multi-agent system adds inventory, payment and shipping coordination.
- **Phase 5.** Evaluator agents are added for quality assurance and continuous improvement.

**A contract review system (an illustrative example)**

- **Start.** The system might begin as a single agent using legal skills. Skills are domain-specific expertise with which an agent is equipped.
- **Later.** As complexity grows, it could evolve into a multi-agent system in which separate agents handle contract analysis, risk assessment and compliance checking. Each of those agents has its own specialized Skills.

In both progressions the multi-agent stage arrives after a single-agent stage. The guide's stated principle for moving along such a path is to "Start simple, measure everything, add complexity only when it delivers measurable value." It describes the best architecture as the simplest one meeting today's requirements while providing a path to tomorrow's capabilities.